**Q: Surely I need `infra/**` in a Claude Code `cwd` relevance signal to cover subfolders? Plain `infra` would match just that one directory.**

That isn't how Claude Code treats these patterns. In the `relevance.signals` block of a plugin's `marketplace.json` entry, `cwd` lists glob patterns tested against the session's working directory to decide when to suggest the plugin. Every `cwd` pattern matches the named directory and everything under it, so `infra`, `infra/` and `infra/**` behave identically.

This block already covers a session started in `infra` or in any folder beneath it:

```json
"relevance": {
  "signals": { "cwd": ["infra"] }
}
```

Listing all three spellings adds nothing and uses up part of the limit, which is 10 `cwd` patterns of 256 characters each.